US Gov DoD tenants share an authority host with GCC High, so the Claude Office add-in's auto-detection identifies them as GCC High. They must therefore always state their cloud as `us-gov-dod`. GCC High and China (21Vianet) tenants are detected correctly and write `us-gov-high` or `china` only to pin the choice, while Commercial and GCC tenants get the default, `global`, which can be left out. These four values belong to the manifest key `graph_cloud`, an enum that never accepts a URL and ties each value to a fixed Graph and Entra endpoint pair.